**Voyage AI's `input_type` argument**

`input_type` is an optional argument that tells Voyage AI what type of text is being embedded. As documented in Anthropic's Claude Cookbooks embeddings guide, it defaults to `None`, and in that case the embedding model encodes the input text directly. The other values are `query` and `document`. With either one, Voyage prepends a special prompt to the text and sends the extended input to the model. Here `vo` is a `voyageai.Client` and `texts` is a list of strings:

```python
result = vo.embed(texts, model="voyage-2", input_type="document")
```